**Can a tool have both `strict: true` and `eager_input_streaming: true`? I'm on Claude Opus 5.6 and want a live preview of the file being written.**

It can, but the live preview isn't guaranteed. In the Claude API, `eager_input_streaming: true` normally turns off buffering and validation of a tool's input so that fragments stream as they are generated. On Claude Opus 5.6 and Claude Sonnet 5.6, a tool that also sets `strict: true` is still checked, and its input can arrive all at once at the end.

Build your interface so it works when the whole input lands late. If you leave `strict: true` off, the fragments stream as they are generated, and your client becomes responsible for handling invalid JSON.